Content Credential signing on the Claude API targets output: supported image, video, and audio files that Claude produces in the code execution sandbox receive a signed C2PA manifest when downloaded through the Files API. Uploads are treated differently. A file you upload is stored as-is, and any Content Credentials it already carried stay with it.